A delivery manager is budgeting for a solo rebuild done with an AI coding agent and asks whether one person really carries it all the way to customers. At Capitec, one person took it to pilot and a team finished it. Anthropic's customer case study reports that a single engineer using Claude Code brought the South African bank's internet banking rebuild to staff pilot in four months, and six engineers then hardened it for release in November 2026. The bank learned as much about people as about code. "The engineering challenge was easier than the human challenge," said Group CIO Andrew Baker, and he gave the reason: "We weren't braced for the fact it was going to be successful."